**Once a team upgrades its claude.ai project, can I ignore the tags on the archived classic project in my cost reports?**

Not yet, and not for past usage. Usage from chats and sessions that started before the upgrade still counts under the classic project and its tags. It doesn't move to the upgraded project, which is the project in the new projects experience that the upgrade creates with its own ID.

What matters is when the chat or session started. New work runs in the upgraded project, while usage from a chat begun before the upgrade stays with the classic one. To report the team's full usage, include both projects. Both IDs work with the project tag endpoints, which are in beta (header `ce-project-tags-2026-10-09`).